One company ships two agents on Claude Sonnet 5.6. The first tidies a game studio's asset folders and should just get on with it. The second advises on production configuration and should touch nothing until told.

The default between acting and advising is steerable by prompt on the Claude API. The tidying agent's system prompt gets a block beginning:

```text
<default_to_action>
By default, implement changes rather than only suggesting them.
```

The rest tells Claude to infer the most useful likely action when intent is unclear, and to discover missing details with tools instead of guessing.

The advisor gets the opposite block:

```text
<do_not_act_before_instructions>
Do not jump into implementation or change files unless clearly instructed to make
changes.
```

It continues by defaulting ambiguous requests to information, research and recommendations, with edits only on explicit request. Each block ends with its closing tag.